**Q: Can you show me one complete run, from a GEO accession to an nf-core pipeline? I believe the bio-research plugin's worked example uses a yeast dataset.**

A: It does. The GEO/SRA guide in the nextflow-development skill of Anthropic's bio-research plugin reanalyzes GSE110004, a yeast RNA-seq study, in four steps:

```bash
python scripts/sra_geo_fetch.py info GSE110004

python scripts/sra_geo_fetch.py download GSE110004 -o ./fastq -i

python scripts/sra_geo_fetch.py samplesheet GSE110004 \
    --fastq-dir ./fastq \
    -o samplesheet.csv

nextflow run nf-core/rnaseq \
    --input samplesheet.csv \
    --outdir results \
    --genome R64-1-1 \
    -profile docker
```

The first command gets the study information. The second downloads FASTQ files with interactive selection, where you choose option [1], the paired-end RNA-Seq samples. The third generates the samplesheet that the pipeline takes as input. The fourth runs nf-core/rnaseq with the yeast genome R64-1-1, continuing with the skill's main SKILL.md workflow.